**As far as I know, actions in the claude-agent-sdk-demos email agent can only return a message and some data. So how would one show a chart when it finishes?**

That limit no longer applies under the UI State and Components Specification for the email agent in `anthropics/claude-agent-sdk-demos`. It extends `ActionResult`, the TypeScript type an action handler resolves to, with an optional `components` array. Each element is a `ComponentInstance`, which describes a custom React component to render. Only `success` and `message` are required on the result. The fields `data`, `suggestedActions` and `refreshInbox` are optional, just as `components` is.

```typescript
interface ActionResult {
  success: boolean;
  message: string;
  data?: Record<string, unknown>;
  components?: ComponentInstance[];
  suggestedActions?: ActionInstance[];
  refreshInbox?: boolean;
}
```